**Q: When GitHub or DeepMind shows zero rounds in S&P Global's funding data, the funding-digest slide should list them as having no activity, correct?**

Not according to the skill. The funding-digest skill in the partner-built S&P Global plugin, published in the anthropics/financial-services GitHub repository, identifies DeepMind, GitHub, Instagram, WhatsApp, YouTube and BeReal as examples of subsidiaries. It says such companies have zero independent funding rounds. Its instruction to Claude is to note them as "acquired/subsidiary" in context and not to report them as "no activity." In the response from the `get_info_from_identifiers` tool, a company owned by a parent carries the status `"Operating Subsidiary"`.